**Timeline: the hooks of `enterprise-devops`, from session start to stop**

`enterprise-devops` is a fictional Claude Code plugin used as the advanced example in the plugin-structure skill, part of the plugin-dev plugin in Anthropic's claude-plugins-official repository. Its hooks, the actions it attaches to events, can be read in the order of a working session. A matcher is the pattern that decides what a hook entry applies to.

1. **The session starts.** A `SessionStart` command hook with the matcher `".*"` runs `hooks/scripts/security/validate-permissions.sh`, with `"timeout": 20`.

2. **A file is about to be written or edited.** The `PreToolUse` entry with matcher `"Write|Edit"` runs `hooks/scripts/security/scan-secrets.sh`, which scans for secrets before the write. This command hook sets `"timeout": 30`.

3. **A bash command is about to run.** The second `PreToolUse` entry matches `"Bash"` and holds a prompt-type hook, meaning written instructions in place of a script. It asks whether the command is safe for a production environment, directs a check for destructive operations, missing safeguards and potential security issues, and states that commands should be idempotent and reversible. Its setting is `"timeout": 20`.

4. **The bash command has finished.** A `PostToolUse` command hook, also matching `"Bash"`, runs `hooks/scripts/workflow/update-status.sh` with `"timeout": 15`, the smallest value in the file.

5. **The `Stop` event occurs.** One entry with matcher `".*"` lists two command hooks together: `hooks/scripts/quality/check-config.sh` with `"timeout": 45` and `hooks/scripts/workflow/notify-team.sh` with `"timeout": 30`. This is the example's illustration of several hooks sharing one matcher entry.

Bash is covered on both sides in this configuration, by a prompt before use and a script afterwards, while Write and Edit have a hook only beforehand.